**The `anthropic-version` header across platforms**

`anthropic-version` is an optional string header on List Workspace Rate Limits, the Claude API's beta endpoint for a workspace's rate limits. The example requests for Claude Platform on AWS and for Google Cloud (Anthropic managed) both send it with the value `2026-10-21`:

```bash
-H 'anthropic-version: 2026-10-21'
```

The example for `api.anthropic.com` sends the identical line. Base URL and authentication differ among the three platforms, but the version header in these examples does not.